**Finishing without the terms: who it's for**

Finishing Enterprise Frontier Safeguards (EFS, beta) setup without the terms suits an approved Claude Platform company whose only need is the data retention exemption. The eligible organizations that the company marked **Internal use** get the exemption, so they can use supported Covered Models (models that require data retention) under Legacy zero data retention (Legacy ZDR). The exemption doesn't turn Legacy ZDR on, and it leaves out organizations that have HIPAA readiness turned on.